A vintage-postcard dealer has 1,500 cards to describe and wants one helper per card, all going simultaneously. The plan meets two separate ceilings.

Fanning out like this suits dynamic workflows in Claude Managed Agents (beta, header `managed-agents-2026-04-01`), where the agent writes a program that runs other agents in session threads. One execution is a workflow run, and it is bounded in width and in total:

| Limit in one run | Value | Effect |
| --- | --- | --- |
| Threads working at once | 64, not guaranteed by the API | No new thread until one finishes |
| Agents started over the run's whole life | 1,000 | No further agent starts; the run ends with `thread_limit_error` |

The first limit only makes work wait, while the second ends the run. The dealer's developer should ask the agent to give each helper several cards, or to spread the cards over more than one run.